An app that sends several unrelated prompts through the Claude Agent SDK, each in its own `query()` call without `resume` or `continue`, has to keep its own cumulative cost figure. Nothing carries over between such calls, as every call's results describe that call alone. The app takes one value per call, the last running total reported, and adds it to a variable of its own. That value is `total_cost_usd` in both TypeScript and Python, and the combined number is still an estimate computed on the client.